`/hooks` is the Claude Code command for viewing hooks, and version 2.1.281 improved its detail screen. That screen now says what kind of hook is selected and where to change it, instead of always pointing at settings.json. The release also rewrote the hooks-disabled, safe mode and managed-hooks-only notices so that each one says what is happening in one plain sentence.